**Tools in the Hugging Face listing for Claude**

The Hugging Face listing in the Claude marketplace, which provides access to Hugging Face Hub information and Gradio AI applications, has a Tools list with ten entries. In the order shown on the page, they are:

1. `hf_whoami`
2. `space_search`
3. `model_search`
4. `model_details`
5. `paper_search`
6. `dataset_search`
7. `dataset_details`
8. `hf_doc_search`
9. `gr1_flux1_schnell_infer`
10. `gr2_0_abidlabs_easyghiblis_ndition_generate_image`

The page itself is at claude.com/marketplace/plugins/hugging-face.